**Design note: what the server keeps for a message thread**

Message threads, a beta Messages API feature (header `message-threads-2026-08-12`), let a client send the full conversation once and then only new messages. This note covers the server-side state and what it implies for a client.

**Contents.** A thread has three parts: the conversation that the API sends to the model, the `system` and `tools` given on the create request, and a fingerprint of the fixed fields, which later requests are checked against. Files are held by reference. Any file that the conversation uses has to remain available for as long as the thread is in use, so file cleanup must wait until then.

**Storage and lifetime.** The thread lives in memory, encrypted under a server-managed key, and never reaches durable storage. The API deletes it no more than 1 hour after its last use. The feature is not eligible for zero data retention (ZDR), but using it has no effect on other ZDR eligible features.

**Management.** Threads can't be listed, read, or deleted through any API. They change neither pricing nor rate limits.

**Consequence: keep a local copy.** When the API can't continue a thread, the continue request fails with a 404 and the code `thread_not_found`. The remedy is a new create request carrying the full conversation, which the client must be able to supply itself.

The local copy also serves two features that reject `thread`. Token counting returns a 400 when the parameter is included, so the client counts the entire conversation with `system` and `tools`. In Message Batches, an item containing `thread` finishes with an `invalid_request_error` in the results, so batch items go without it.